**Q: We already run an agent on the Claude API. What does the Anthropic and AWS cost webinar offer developers who want to find out whether their changes actually save money?**

The second cost comparison in "Tokenomics on AWS: Control and optimize your Claude spend," scheduled for October 21, 2026, is for builders on the Claude API. Anthropic and AWS will show a three-step loop. First, measure cost per completed task for an existing agent. Next, use Claude Code to find savings in the API application and apply them. Finally, measure again and compare the results. The unit of measurement is the completed task, and the webinar's description says the price per token is only part of the cost of running Claude on AWS.